The Anthropic Console supports iterating on a prompt through versions: a user creates a new version of the prompt and re-runs the test suite, the set of test cases already assembled, to improve results quickly. Anthropic's July 9, 2024 announcement said that refining a prompt now took fewer steps as a result. The same announcement added the ability to compare the outputs of two or more prompts side by side.